Routine requests to raise a Claude Enterprise member's spend cap go to a named Owner, who approves within a range agreed in advance with the budget owner. A change to a group cap (the limit every group member inherits) or to the organization ceiling (the monthly total) is left for the budget owner to decide. Working out this division while setting the caps, before any request lands, is called deciding the escalation split.